**The `anthropic` gem: one install command, one `require`**

`anthropic` is the gem name of the Ruby SDK used to work with Claude Managed Agents. It is added to a machine with `gem install anthropic` and loaded into a program with `require "anthropic"`. After the `require` line has run, the program can construct `Anthropic::Client` and reach Managed Agents calls such as `client.beta.agents.create` and `client.beta.sessions.create`.

```bash
gem install anthropic
```

```ruby
require "anthropic"

client = Anthropic::Client.new
```